**Why does the Activity Feed go quiet? Interpreting a gap in Inference hooks records**

An analyst at a Claude Enterprise organization opens the Activity Feed and finds regular Inference hooks entries until mid-morning, then one `inference_hooks_circuit_breaker_tripped` activity, then nothing from Inference hooks for twenty minutes. The gap doesn't mean that members stopped working.

The circuit breaker trips when the organization's AI security server, the service that issues allow or deny verdicts, produces sustained webhook failures, meaning exchanges with no usable verdict. Each trip is logged as exactly one activity. For as long as the breaker is tripped, per-request Inference hooks activities aren't recorded, so the trip entry alone represents the window.

**What happened to requests during the gap?** Enforcement had stopped and Anthropic had quit sending them to the server. The organization's failure handling setting applied to all of them, blocking them or passing them uninspected.

**Which traffic caused it?** It could be any kind. Failures on prompt, tool call and file frames feed the same breaker, so faulty file handling alone can suspend prompt and tool call checks.

**How can the gap end?** One way is automatic. From 3 minutes after the trip, Anthropic sends a test prompt no more than about once per minute. The first valid verdict, whether allow or deny, resets the breaker and brings enforcement back, while a webhook failure means the breaker stays tripped and the checks repeat. The other way is manual, since an Owner can turn **Enforce verdicts** back on whenever they choose.

**Why might a gap outlast the server fix?** Ask whether an Owner changed the configuration after the trip, because that stops the automatic checks.